In Managed Agents, adaptive thinking is always on. Claude therefore determines for each request whether to think and for how long. This differs from the Claude Messages API, where adaptive thinking is on by default and `thinking: {"type": "disabled"}` turns it off on models that accept that value. Always on doesn't mean Claude thinks on every request, since adaptive thinking can skip it.